**Q: I came across Atlar in the Claude marketplace and I've never heard of it. What does the company actually do?**

Atlar is a treasury platform for finance teams. Its listing in the Claude marketplace calls it "the AI-native treasury platform for finance teams" and says it brings five areas together in one place: cash management, payments, forecasting, bank reconciliation and investments. According to the same listing, Atlar does this across 100+ countries of bank and ERP (enterprise resource planning) connections. The marketplace entry itself is for the Atlar connector, which lets Claude query a user's live Atlar data, including accounts, balances, transactions and forecasts.